A developer who has one tool working with Claude on Amazon Bedrock and wants a second needs only two small Python edits, provided the tool use foundation is in place. One edit lists the new tool's JSON schema in the array of tools passed to Claude. The other teaches the routing function, which executes tools by name, to handle the new name. Claude Academy's "Claude with Amazon Bedrock" course makes these edits in the `tools` array inside `run_conversation` and in the `run_tool` function.

```python
tools=[
    get_current_datetime_schema,
    add_duration_to_datetime_schema,
    set_reminder_schema
]
```